On a night shift at a hotel's front desk, a receptionist scrambled a colleague's puzzle toy and jotted down each twist as he made it. Now he wants it back in order, and he wonders whether that list of twists is enough to get help or whether he must photograph the thing.

The list is an accepted starting point. The Cube Solver plugin in the Claude marketplace includes a skill called cube-solver, and its description says to use it when someone has a mixed-up 3x3 puzzle cube, "the toy with six colors that turns", and wants to get it solved. The description names three inputs the skill can work from: photos of the cube's sides, the colors typed out, or the turns that mixed it. The receptionist's notes match the third, and photos or typed colors remain open to him as well.